**A later command runs before one that awaits confirmation**

While a `bash` call sits unconfirmed, commands issued afterward may go ahead of it, because waiting for confirmation doesn't occupy the shell. A command that is actually executing is different: the next `bash` call can be held until it finishes, even if the two come from separate scripts. The cause is the single shell that all of a thread's scripts share in a cloud environment, under async tools in Claude Managed Agents (beta).